Mateusz is doing a delicate database refactor and doesn't want notes from his other Claude Code terminals landing in that session. The project's shared settings already block them, yet his launcher script passes `--settings` and messages still arrive.

Incoming cross-session messages are governed by `crossSessionInbound`. When it is `refuse`, Claude Code discards the incoming messages that the setting covers. Where the value lives matters. The `--settings` flag and other sources can override a `refuse` in `.claude/settings.json` or in user settings, which explains what Mateusz saw. A `refuse` in `.claude/settings.local.json` applies over every other source, so he puts it there:

```json
{
  "crossSessionInbound": "refuse"
}
```

This limits what the session receives. Sending is controlled separately, with permission deny rules.